# Questions and Answers on Structuring ASM Output

The answers below come from the field classification guide of the instrument-data-to-allotrope skill (Bio-Research plugin, `anthropics/knowledge-work-plugins` repository), which maps instrument data to the Allotrope Simple Model (ASM).

**Where do results of peak integration or cell classification go?**
Anything that an algorithm or processing method yields from raw data belongs in `processed-data-aggregate-document`. The parameters of that processing are recorded in `data-processing-document`.

**Which results count as processed?**
The guide lists integrated peaks (`peak-list`) and cell size histograms (`cell-diameter-distribution`). Corrected spectra and other baseline-corrected data, along with fitted curves such as a standard curve fit, sit in the `processed-data-document`.

**What does a `data-processing-document` contain?**
The guide's example has four entries: `cell-type-processing-method` set to "trypan blue exclusion", `cell-density-dilution-factor` of 2 with unit "(unitless)", `minimum-cell-diameter-setting` of 5 µm and `maximum-cell-diameter-setting` of 50 µm.

**How is a calculated value written?**
The example uses three fields. `calculated-data-name` is "viability", `calculated-result` is the object `{"value": 95.2, "unit": "%"}`, and `calculation-description` reads "viable cells / total cells * 100".

**What format do timestamps take?**
They follow ISO 8601, and the guide's sample value is `2024-01-15T10:30:00Z`.

**Where do fields that were not computed go?**
The decision tree assigns raw instrument output to `measurement-document` and the sample's ID, name, type and batch to `sample-document`. Configurable parameters go to `device-control-aggregate-document`, whereas environmental conditions like temperature and humidity go to `device-control-document`. Information on the instrument is divided between `device-system-document` for hardware specs and `data-system-document` for software and files.